A university instructor is revising a software engineering course and asks herself which parts of a developer's job AI is said to handle now. She wants named tasks to put in front of students for discussion.

Anthropic's 2026 Agentic Coding Trends Report, a guide published on claude.com, supplies a list. Looking back on 2025, it says engineering teams discovered that AI can now handle entire implementation workflows, and it names four activities: writing tests, debugging failures, generating documentation, and navigating increasingly complex codebases. An implementation workflow is the run of work involved in building software, and the report's claim covers that workflow in its entirety.

The instructor can put the four activities on a slide, label them as Anthropic's claim about what engineering teams found, and have students compare the list with the work in their own projects.